**Connector sign-in fails or some Microsoft files can't be read**

Two symptoms in Claude Desktop on 3P can point to a pinned proxy auto-configuration script: users are unable to complete connector sign-in, or Claude cannot read certain files. The cause may be a proxy that blocks a connector host or demands its own sign-in. One fix is to let that host through the proxy with no sign-in. Another, available when the firewall permits direct connections to Microsoft, is making the script answer `DIRECT` for both that host and the Microsoft Graph host, followed by an app restart. The affected component is the local Microsoft 365 connector.